**Q: Don't task budgets require an Opus 5-series model? We have a service pinned to an Opus 4 release and expected to be locked out.**

That depends on which release it is pinned to. Task budgets (beta), the advisory token total for an agentic loop on the Messages API, reach back to Claude Opus 4.7, the lowest-numbered Opus model listed. Opus 4.7 is listed on the Claude API, Claude Platform on AWS, Claude Models on Google Cloud (Anthropic managed and Google managed) and Microsoft Foundry (hosted on Anthropic). Microsoft Foundry (hosted on Azure) is the exception.

Claude Opus 4.8 has no such gap. Along with Claude Opus 5 and Claude Opus 5.5, it is listed on every platform, Foundry hosted on Azure included. The request needs the `task-budgets-2026-03-13` beta header.